**Tool search tool: when to choose it**

The tool search tool fits Claude API applications that need to load tools on demand without breaking their prompt cache. A conversation can begin with a small set of always-loaded tools, which are cached, while the remaining tools are deferred with `defer_loading`. Additional tools are discovered as needed and load as `tool_reference` blocks in the conversation history. The application keeps the same cache hit on every turn.